Progressive disclosure, as the skill-development skill in Anthropic's plugin-dev toolkit describes it, is a three-level loading system that Claude Code plugin skills use to manage context efficiently. The first level is metadata, the skill's name and description, about 100 words that are always in context. The second is the `SKILL.md` body, under 5k words, loaded when the skill triggers. The third is bundled resources, loaded as Claude needs them. That last level is described as unlimited because scripts can be executed without being read into the context window.